**Q: I use Claude through my company's Enterprise plan. My understanding is that spend alerts go only to admins, so I'd have to email someone if I needed more room. Correct?**

That is mistaken on both points. Claude Enterprise spend alerts reach users as well as admins. Users are notified in the app at 75% and again at 95%, and they can request an increase without leaving Claude. Admins get their own alerts on a slightly different schedule, at 75% and 90% of an organization spend limit. Anthropic announced both kinds of alert among the new analytics and cost controls for Claude Enterprise.